A weekly performance report for a bookkeeping assistant lists one number per build: average seconds until a reply starts. The assistant recently began uploading only new messages to the Claude API, and the developer can't tell whether a mediocre week means a small benefit or a broken setup.

The report lacks a count. With a message thread, calls after a conversation's first should be small because they carry only new messages. A failed continue sends the whole conversation again, and an SDK helper may do that, or drop the thread, without raising an error. Request bytes expose what the error log can't.

The developer logs the byte size of every request, sets aside each conversation's first call, and counts the large requests that remain. That count goes beside every timing figure, so a reader can see how many full uploads each timing includes.